`Authorization: Bearer <token>` is the header form for Claude API requests that authenticate with an access token from `ant auth login`, the `ant` CLI's login command. The word `Bearer` comes first and the token follows it. In a `curl` command, the option looks like this:

```bash
-H "Authorization: Bearer $(ant auth print-credentials --access-token)"
```

The token does not belong in `x-api-key`, because that header accepts API keys only.